The `input_examples` on a Claude API tool definition, an array of sample input objects, become part of the prompt. They appear there alongside the tool's schema and give Claude concrete patterns of well-formed tool calls. Those patterns signal three things: the occasions for including an optional parameter, the formats that values should take, and the way to structure complex inputs.